`--approve-harness` is the flag that clears the harness-integrity gate in `runner-scaffold.mjs`, the claude-api skill's eval runner scaffold for Claude apps. Until the scaffold has been run once with this flag, the first run exits with code 2. The human user is the one who passes it. A coding agent that builds the eval does not supply the flag itself, because the approval is the user's to give.